Allowing a short reply on one turn and a long one on the next does not require a new message thread (beta) on the Claude Messages API. A thread restricts two groups of fields: those sent only on the create request, and the fixed fields such as `model` that must never vary. Everything outside those groups is free to change turn by turn, which includes `max_tokens`, `stop_sequences`, `stream`, `metadata` and `service_tier`. Do not assume this for `fallbacks`, a special case handled apart from the rule.